Implementers under pressure to deliver machine-to-machine authorization for the Model Context Protocol (MCP) quickly were expected to reach for client secrets, because those already had wide support. JWT Assertions as per RFC 7523 were seen as where things were heading over the longer term. This split between the near-term and long-term choice for the OAuth client credentials flow was set out in SEP-1046, dated 2025-07-23, a proposal kept as a historical record that does not reflect protocol changes made after it became Final.